**Q: I tab away while Claude Code works and come back to find it has been stuck waiting on me for ages. What does the claude-code-setup plugin suggest for people who multitask like this?**

Its claude-automation-recommender skill suggests two Notification hooks. Such hooks run when Claude Code sends notifications, and a matcher selects the notification type.

With the `permission_prompt` matcher, the skill recommends playing a sound, sending a desktop notification or logging permission requests, so that you never miss a permission prompt while multitasking. With the `idle_prompt` matcher, which fires when Claude is waiting for input (60+ seconds idle), it recommends playing a sound or sending a notification when Claude needs attention, so that you know when Claude is ready for your input.